When a private equity user asks "where should we deploy AI" or "which portcos are ready for AI" (portcos being portfolio companies), the wording matches the triggers of one particular skill. So do "AI readiness", "AI opportunity scan", "AI across the portfolio" and "AI quick wins". These requests fit its intended uses: annual planning, quarterly portfolio reviews, and choosing which companies receive AI investment first. The skill they trigger is `ai-readiness`, published by Anthropic in the GitHub repository anthropics/financial-services.